**I started the MCP Inspector's "never acknowledged" test server, subscribed to a resource, and it was acknowledged just fine. Is the config broken?**

The config is behaving as designed, despite its name. `test-servers/configs/subscriptions-never-acknowledged-http.json` acknowledges your first subscription and refuses every later listen, so you need to subscribe to a second resource to trip the `Not acknowledged` badge.

From the root of the Inspector repo, with the composable test servers built:

```bash
node test-servers/build/server-composable.js --config test-servers/configs/subscriptions-never-acknowledged-http.json
```

Add the URL printed on stderr as a server and connect on the modern era (MCP revision 2026-07-28), since the stream-status badge exists only there. `Not acknowledged` marks a `subscriptions/listen` that got a plain result without `notifications/subscriptions/acknowledged`, and the Inspector does not retry it.